An `evaluation` of `{"type": "auto", "evaluated_permission": {"type": "ask", "reason_code": "indeterminate"}}` marks a Claude Managed Agents tool call on which the server reached no determination. The tool's permission policy is `auto`, which lets the server evaluate each call, but here the server neither cleared nor denied it. The event's top-level `evaluated_permission` is `"ask"`, and the call is paused for your approval, which you give or refuse with a `user.tool_confirmation` event.